**Q: Claude ran a command, the sandbox blocked it, and then Claude tried the same command again without the sandbox. Is that a bug in Claude Code?**

No, that is the default behavior. Claude Code has a Boolean setting, `sandbox.allowUnsandboxedCommands`, whose default is `true`. While it is `true`, Claude can retry a command outside the sandbox by passing the `dangerouslyDisableSandbox` parameter, and a block from the sandbox is one typical reason for such a retry. Whether you see a prompt before the retry depends on your permission mode and permission rules.

To remove that option, set the key to `false`:

```json
{
  "sandbox": {
    "enabled": true,
    "allowUnsandboxedCommands": false
  }
}
```